Brewery co-op members want a color-coded board of the supplier websites configured for Claude in Slack. The developer has green and red ready and wonders whether two colors are enough.

Three are needed. In the Activity Feed, the Claude Tag events `ccr_agent_proxy_rule_created` and `ccr_agent_proxy_rule_updated` describe a domain entry, and their `action` field says which kind of entry it is:

```python
ACTION_COLORS = {
    "allow": "green",             # an allow entry
    "deny": "red",                # a block entry
    "require_approval": "amber",  # an entry that requires approval
}
```

This Python dictionary covers every value of `action`. The board receives an event only for changes made while the Compliance API is on for the organization, whether they were made in claude.ai or through the Claude Tag API. That API is in beta and is limited to Claude Enterprise organizations.